**Q:** Can a deck that Claude makes in Claude Desktop on third-party (3P) play a Loom recording right on the slide? Does an admin need to enable that?

**A:** It can in Claude Desktop 20.3155.0 or later. Paste the video's link onto a slide. YouTube, Vimeo, Loom, and Google Drive are supported. Where Slides is turned on, videos are on by default, except in Claude for Government.

The player loads directly from the video's site, so your device must be able to reach that site's hosts. A slide links to the video instead of playing it if videos or non-essential services are turned off, or if the organization is HIPAA-ready on the Enterprise Admin Console.